**`model` and `execution_identity` in the Archive Agent example**

`model` is a nested object in the example agent that the beta Archive Agent endpoint of the Claude API returns. It holds `id`, `effort`, `inference_geo` and `speed`. Beside it, `execution_identity` is an object whose `type` is `service_account`. This excerpt of the Managed Agents agent object shows both:

```json
{
  "execution_identity": { "type": "service_account" },
  "model": {
    "id": "claude-opus-5-5",
    "effort": { "type": "low" },
    "inference_geo": "inference_geo",
    "speed": "standard"
  }
}
```